**Claude (third-party) and the two migration options**

Claude (third-party) is the name for Claude Desktop running on an organization's cloud provider, such as Amazon Bedrock. Once the organization has moved to Claude Enterprise, messages inside Claude Desktop refer to that earlier app as `your other Claude setup`. The administrator running the migration picks exactly one of two options. The first moves everyone to Claude Enterprise. The second lets each user switch between the cloud provider and Claude Enterprise at sign-in.